Noor, a consultant, is chatting with a client in the Slack channel that their two companies share. She asks Claude to dig up last quarter's discussion from another channel and turn it into a web page for the client. Claude is answering in the channel, but it does neither task.

In a Slack Connect channel, meaning one shared with another company, Claude Tag leaves out several things. It doesn't search your workspace, look up people or channels, or read other channels. It doesn't publish artifacts, the web pages hosted on claude.ai, and it doesn't set up routines. Routines that were set up in the channel before it was shared don't run there either, so any that Noor's team created earlier have stopped. These limits hold whether **How should Claude work in channels with guests** is **Channel only** or **Full access**.